When a Claude API response neither finishes the turn nor asks for a tool, an agent loop still needs something to return. In the Claude Cookbook's tutorial on programmatic tool calling, the traditional Python loop handles this case by printing a notice and exiting. The caller receives the first text block if one exists, and otherwise this string:

```python
f"Stopped with reason: {response.stop_reason}"
```

The branch applies to every `stop_reason` other than `end_turn` and `tool_use`, which the loop labels an "Unexpected stop reason".